Rollup Breakdown (API type `ROLLUP_BREAKDOWN`) is a TRES Finance report that expands aggregated transactions. Its one tab, raw_data, has 46 columns and follows the Transaction Ledger's structure, with Rollup Parent TX Hash added. The TRES Finance report catalog lists rollup verification, granular staking analysis of individual reward events and audit detail as its uses. Only organizations using rollup/aggregation rules have a reason to run it, and it comes out empty if no rollups are configured.